A backend developer finished a feature in a git worktree, and a cleanup script in another terminal tab removed that worktree. Back in the first tab, still sitting in the old path, she typed `claude` and the session never started.

Claude Code needs to read its working directory at launch. When the directory was deleted or moved after the shell entered it, Claude Code exits with code 1 before starting the session. This happens in interactive mode and in non-interactive mode alike. The message takes one of two forms:

```text
The current directory no longer exists (it was deleted or moved). Start Claude Code from an existing directory.
error: The current working directory was deleted, so that command didn't work
```

Both forms share one cause and one fix. She changed to her main project directory, which still existed, and ran `claude` again.